The head of product at a sales-coaching startup has a question for her engineers. Customers talk to prospects in ordinary Zoom calls, in webinars, and through a support line, and she wants the app to react to those conversations as they happen. Is there one way to get at all of that live material?

Zoom Realtime Media Streams (RTMS) covers it, according to the `zoom-rtms` skill in the partner-built Zoom plugin for Claude. RTMS gives an app real-time access to five kinds of data: audio, video, transcript, chat, and screen share. It draws that data from four Zoom products: meetings, webinars, Video SDK sessions, and Zoom Contact Center Voice. For her team, the calls and webinars map to the first two products, and the support line is covered if it runs on Zoom Contact Center Voice.